**I'm tightening our domain settings for Claude Science. Those only touch science code in the cloud, so nothing else changes, correct?**

They reach further than that. On Claude Team and Enterprise plans, **Domain allowlist** and **Additional allowed domains**, the network settings that an Owner manages for the organization, also apply to Cowork tasks and to the virtual machine on members' computers.

Keep this in mind when you trim the list. If members use a package mirror there, leave the mirror's host in **Additional allowed domains**, even while you remove other package sites to block installs in the cloud.